Trimming conversation history before sending a tool result can switch off Claude's thinking without warning. With a fixed thinking budget on the Claude API (extended thinking, set by `budget_tokens`), the request still succeeds, but it is served with thinking disabled whenever the unfinished assistant turn begins with something else. To prevent this, send that turn back complete and in its original order. The piece that must survive, in first position, is the thinking block.